**Code review: a thin `get_expenses` tool definition for the Claude Messages API**

A developer submitted this Python tool definition for an expense-analysis agent:

```python
{
    "name": "get_expenses",
    "description": "Returns expenses.",
    "input_schema": {
        "type": "object",
        "properties": {
            "employee_id": {"type": "string", "description": "The unique employee identifier"},
            "quarter": {"type": "string", "description": "Quarter identifier: 'Q1', 'Q2', 'Q3', or 'Q4'"},
        },
        "required": ["employee_id", "quarter"],
    },
}
```

The review compares it with the definitions in the Claude Cookbook tutorial on Programmatic Tool Calling (November 24, 2025), the capability in which Claude writes code that calls tools.

**Structure.** The `name`, `description` and `input_schema` fields are present, and the schema has `"type": "object"`, `properties` and `required`. The Cookbook's definitions carry a fourth field, `input_examples`, which is absent here. It is a list of sample inputs that fit the schema:

```python
"input_examples": [
    {"employee_id": "ENG001", "quarter": "Q3"},
    {"employee_id": "SAL002", "quarter": "Q1"},
]
```

**Output shape.** "Returns expenses." says nothing about what comes back. The Cookbook version ends its description with a "RETURN FORMAT" part. It states that the tool returns a JSON string containing an array of expense objects, that the array is not wrapped in an outer object with an `'expenses'` key, and that `json.loads()` yields a list directly. An output example follows.

**Valid values and rules.** The Cookbook description lists the categories: 'travel', 'lodging', 'meals', 'software', 'equipment', 'conference', 'office' and 'internet'. It also marks as important that only expenses with status='approved' count toward budget limits. The submitted description should state both, just as the Cookbook's `get_team_members` description names its available departments.